**One allowlist entry for "the Anthropic AWS account" should cover both our bucket and our key alerts, correct?**

You need two entries. An organization on Enterprise Frontier Safeguards (EFS), in beta on Claude Platform, checks its own logs to see who reaches its Amazon S3 bucket and customer-managed key, and AWS CloudTrail shows a different Anthropic account for each.

For the bucket, `AssumeRole` calls into the IAM roles your setup created should come from the account your setup file named, which is `804820989669` in the Claude Console's setup files. Look in **Event history** in `us-east-2`. For the key, calls from outside your team should show `userIdentity.accountId` `915198916910`, with a `userIdentity.principalId` ending in `:anthropic-cmek`.

When an alert turns up another caller on either resource, contact your Anthropic account team.